It is late in an on-call shift, and an operations engineer wants to check one item attached to an agent session. She has a terminal, an Anthropic API key and the two IDs, and she has no wish to set up a project for a single lookup.

One curl command against the Claude API does it. The endpoint is Get Session Resource, in the Managed Agents beta, which returns a session's GitHub repository, file or memory store resource. She sets `SESSION_ID`, `RESOURCE_ID` and `ANTHROPIC_API_KEY` in her shell and runs:

```bash
curl https://api.anthropic.com/v1/sessions/$SESSION_ID/resources/$RESOURCE_ID \
    -H 'anthropic-version: 2026-10-21' \
    -H 'anthropic-beta: managed-agents-2026-04-01' \
    -H "Authorization: Bearer $ANTHROPIC_API_KEY"
```

The key travels as a bearer token in the `Authorization` header. This form targets `api.anthropic.com`; Claude Platform on AWS and Google Cloud (Anthropic managed) use other hosts and credentials.